Release channels for Claude Code plugins are built from two marketplaces (plugin catalogs) that point at different refs of the same plugins. Each user group receives its own marketplace through its own settings. The stable group gets this `extraKnownMarketplaces` entry, which registers the marketplace on the group's machines:

```json
{
  "extraKnownMarketplaces": {
    "stable-tools": {
      "source": { "source": "github", "repo": "your-org/stable-tools" },
      "autoUpdate": true
    }
  }
}
```

The early-access group gets the same setting for the second marketplace, `latest-tools`.